The platform team at a genomics company routes all its AI traffic through the company's cloud account and an internal proxy. Their architect assumes the organization's new health-data setting for Claude will follow that traffic.

It won't. Claude Code sessions aren't eligible for the HIPAA configuration when they connect through Amazon Bedrock, Google Cloud's Agent Platform, Microsoft Foundry, Claude Platform on AWS, a Claude apps gateway, an LLM gateway, or any other custom `ANTHROPIC_BASE_URL`. Claude Code keeps working on those connections but doesn't apply the configuration. The eligible route is a Claude Enterprise account connecting directly to the Claude API.

Entering `/status` in Claude Code reveals the route: `API provider` appears for a cloud provider or Claude apps gateway, and `Anthropic base URL` appears when `ANTHROPIC_BASE_URL` is set. Administrators can use managed settings to block cloud providers and gateways.